**Spacefast plugin for Claude: which tools deal with domains and DNS?**

The Spacefast plugin's tool list in the Claude marketplace includes four with domain or DNS in their names:

- `addSpaceCustomDomain`
- `checkDomainAvailabilityBatch`
- `applyDomainDnsRecordBatch`
- `attachDomainDnsProviderZone`

Going by the names, they concern a custom domain for a Space, domain availability checks in a batch, DNS records applied in a batch, and a DNS provider zone. They sit alongside a feature that Spacefast's listing describes in plain words, which is connecting your own domain to the website, dashboard, report or small web tool that you publish.